**Puzzled asker:** All I changed was the advisor in my agent's multiagent configuration. Now creating a capped session fails with a 400. The advisor only gives input, so why would the cap care about it?

**Answer:** Its consultations cost money that the cap has to count. In Claude Managed Agents, advisor consultations are charged to the same session budget (beta) that the threads share, priced at the advisor model's own rates. A budget can track only consumption the platform can price, so the advisor must use a model with a public list price. If it doesn't, the budgeted create is rejected with a 400 error saying no list price is available for the model. Choose an advisor model that has a list price, or create the session without a budget.